After a test run of her Claude-powered product-review classifier, a developer at an online bike shop wants to see which reviews scored badly. Her old method was scrolling through hundreds of lines of printed output. An eval built with `/claude-api build-eval`, a command of the `claude-api` skill, presents its results in a `report.html` file.

An eval runs the app on example inputs and grades each output, and `report.html` is the place to review individual cases, prompts and per-case scores. In the chat, Claude prefers to give her the path to the file and a one-line headline instead of listing everything. It calls out one or two specific cases only when there is a reason to look at those first. She reads the headline, opens the file and inspects the low-scoring reviews there.